The workflow in a Claude Managed Agents dynamic workflow is written by the agent itself. Dynamic workflows let an agent run many agents in phases as a background workflow run. For a developer who wants such a run to cost less, finish sooner or produce better results, the first step is to read the workflow the agent wrote. Changes come only after that reading.